A budgeting specialist changes a figure on one tab, and the same figure on another tab stays where it was. Claude, following the 3-statement-model skill from the model-builder plugin in Anthropic's anthropics/financial-services repository, validates cross-tab linkages, the connections between sheets, with three checks. The first confirms that values appearing on multiple tabs are linked rather than duplicated, which is the check that speaks to the specialist's stale number. The second verifies that the totals of supporting schedules tie to the corresponding line items on the main statements: the Income Statement, Balance Sheet and Cash Flow Statement. The third checks that period labels align across all tabs. These checks belong to the skill's formula validation step, which comes after data entry and before the sheet-by-sheet quality checks.